**Intuition Pumps: How the Bio-Research Plugin Frames Research Ideas**

Anthropic's knowledge-work-plugins repository on GitHub contains a Bio-Research plugin, and one of its skills is scientific-problem-selection. A reference file in that skill, titled "Intuition Pumps for Scientific Problem Ideation", is meant to help scientists produce high-quality research ideas. It does this in two ways: it supplies systematic prompts, which it calls "intuition pumps", and it identifies the traps that commonly arise during ideation.

The guide starts from a premise about how research works. Most projects in biological and chemical science, it holds, involve perturbing a system, measuring it, and analyzing the data. Its three pillars of scientific work match those activities: Perturbation, Measurement, and Theory/Computation. Every pillar has two dimensions, Logic and Technology.

Theory/Computation shows how the split works. On the Logic side, a scientist uses computational tools to make discoveries, such as applying AlphaFold to identify protein functions. On the Technology side, a scientist builds new algorithms or models, such as machine learning architectures for biological data. According to the guide, learning which of these areas resonates with a scientist can help identify that person's niche and steer ideation.

Before any pump is applied, the skill instructs Claude to spend 5-10 minutes on discovery questions, a stage called Phase 1. These cover the user's research field, existing strengths and constraints, meaning the time horizon, the resources available, and whether the project must connect to existing work. One further question asks what excites the user most about science: building new tools, discovering fundamental principles, solving practical problems, or understanding dynamic processes.